**Q: A friend mentioned some Claude giveaway where you invited people and could get a paid plan for free. What was that about?**

That was the Claude 4 Invite Contest, a referral sweepstakes for existing Claude users. You invited friends and family to try Claude 4 through a personal referral link, and successful referrals entered you into a random drawing. The prize was four months of the Max plan for the Claude apps, valued at $400.

Referring someone did not guarantee a reward, because it only earned an entry in the drawing. The contest was open to Free, Pro and Max plan users aged 18 or older in a set list of countries and regions, and winners were selected daily from May 27 to June 4.